Sofia's team is taking its tracing backend offline for a weekend rebuild. She wants Claude spans to stop arriving during the work, and she hopes the missed ones will be sent on Monday.

Stopping them is a single update to the telemetry destination, the OpenTelemetry endpoint registered for her organization in the Claude API. She sends this body to `POST /v1/organizations/telemetry_destinations/{destination_id}`:

```json
{"state": {"type": "disabled"}}
```

Deliveries to that destination then stop. Her hope for Monday won't be met, though: spans produced while a destination is disabled aren't delivered later. A workspace's spans do go to every enabled destination that covers it, so another enabled destination covering the same workspaces would still get them.

If the destination is already disabled when the request arrives, it keeps its existing `reason`. The `state` field can't be `null`.